**Q: I assumed `ToolInputSchemas` in the TypeScript Agent SDK only handled shell and file tools. Do I need my own types for the MCP, task and scheduling tools?**

No, the union exported from `@anthropic-ai/claude-agent-sdk/sdk-tools` reaches well beyond shell and file tools. These members are also included:

* **MCP (Model Context Protocol):** `McpInput`, `ListMcpResourcesInput`, `ReadMcpResourceInput`, `ReadMcpResourceDirInput`, `RefreshMcpToolsInput`
* **Tasks:** `TaskCreateInput`, `TaskGetInput`, `TaskListInput`, `TaskStopInput`, `TaskUpdateInput`
* **Cron:** `CronCreateInput`, `CronDeleteInput`, `CronListInput`
* **Plan mode and worktrees:** `EnterPlanModeInput`, `ExitPlanModeInput`, `EnterWorktreeInput`, `ExitWorktreeInput`
* **Others:** `ArtifactInput`, `ProjectsInput`, `PushNotificationInput`, `RemoteTriggerInput`, `ReportFindingsInput`, `ScheduleWakeupInput`, `ShowOnboardingRolePickerInput`, `WorkflowInput`

You can import any of these individually, or use the whole `ToolInputSchemas` union when code has to accept input for several built-in Claude Code tools.